Which build is actually running? Nobody at a translation agency can say for the containers that connect Claude to its private glossary tools. The deployment file names the images loosely, and no one has checked for newer releases since launch.

Those containers belong to an MCP tunnel stack on Claude Platform, which is in research preview. The hardening guidance for images has two halves. Images should be pinned by SHA-256 digest, which identifies the exact image being deployed. They should also be kept updated, by tracking new proxy releases.

The agency needs both habits. Its developer replaces the loose image references with digests, assigns someone to follow proxy releases, and changes the pinned digest when moving to a new release.